Building an eval (test inputs, a runner and grading) for a Claude-powered app begins with naming the thing to be measured, such as a classifier or an agent loop. In the `claude-api` skill, that choice can be stated up front as an argument to the eval-building command, `/claude-api build-eval`. Without an argument, the skill opens its interview by asking which use case or feature the user is trying to evaluate. If the app does several things, it also asks which one needs a number first.